**How can I check whether ZDR is actually on for my Claude Platform account?**

Go to Settings > Privacy Controls > Data retention period on your account. That is where Claude Platform users can confirm that zero data retention (ZDR) is applied. ZDR is the arrangement under which Anthropic does not store your inputs or outputs except where needed to comply with law or combat misuse or harm. It is subject to Anthropic's approval, and requests are reviewed and applied per organization. If you have questions about what you find there, Anthropic's Sales Team is the contact for ZDR questions from Claude Platform customers.